**Briefing: Configuration Tools in the Stytch Plugin**

"Manage your Stytch Project" is the tagline of the Stytch plugin in the Claude marketplace. What the plugin supplies is the Stytch MCP Server, described in its listing as enabling AI assistants to manage a Stytch Project programmatically, covering Redirect URLs, Email Templates and more. Part of that "more" is a group of six tools, or callable operations, that read and change configuration.

Two of them concern password strength. An assistant reads the password strength configuration with `getPasswordStrengthConfig` and sets it with `setPasswordStrengthConfig`.

The remaining four concern SDK configuration, which the Stytch MCP Server splits into Consumer and B2B variants. For the Consumer SDK configuration, the read tool is `getConsumerSDKConfig` and the write tool is `updateConsumerSDKConfig`. The B2B side has its own pair, `getB2BSDKConfig` and `updateB2BSDKConfig`. Consumer and B2B settings are thus reached through separate tools rather than through one shared pair.

The verbs differ in one detail. Password strength is changed by a tool whose name begins with "set," while both SDK configurations are changed by tools whose names begin with "update." All three read tools begin with "get."